Docker, Docker Compose and OpenSSL are the software that a machine must have for the MCP tunnels quickstart, which connects Claude to a private MCP server on Claude Platform (research preview). OpenSSL has to be version 1.1.1 or later, and the machine also needs outbound internet access. OpenSSL comes preinstalled on macOS and on most Linux distributions. On Windows it is a separate install, and the `openssl` binary must be on the `PATH`.